# Which failures a Zoom meeting bot retries, and which stop it

A Linux bot built on the Zoom Meeting SDK can fail at three points on its way into a meeting. The bot guide in the partner-built Zoom plugin (anthropics/knowledge-work-plugins) treats each point differently.

The first is the REST lookup. The bot sends a GET request to `https://api.zoom.us/v2/meetings/{meetingId}` with an `Authorization: Bearer` access token in order to store the meeting number, password and start time. A REST API failure means aborting, because without meeting info the bot has no way to proceed.

The second is the `Join()` call, which can return an error at once. The example sorts those errors like this:

```cpp
bool shouldRetryJoin(SDKError err) {
    switch (err) {
        case SDKERR_WRONG_USAGE:
        case SDKERR_INVALID_PARAMETER:
        case SDKERR_MODULE_LOAD_FAILED:
            return false;  // Configuration errors, don't retry

        case SDKERR_NETWORK_ERROR:
        case SDKERR_SERVICE_FAILED:
            return true;   // Network/server issues, retry

        default:
            return true;   // Unknown error, retry to be safe
    }
}
```

Configuration errors end the effort, network and server errors earn another attempt, and unrecognized codes are retried as the safe choice.

The third point comes later, through the SDK callback `onMeetingStatusChanged(MeetingStatus status, int iResult)`. A status of `MEETING_STATUS_INMEETING` counts as a successful join. On `MEETING_STATUS_FAILED`, the handler compares `iResult` with `MEETING_FAIL_OBF_OWNER_NOT_IN_MEETING` and, on a match, flags the owner as absent. That case gets special handling because the bot joins with an OBF ("on behalf of") token, and it cannot enter until the user who owns that token is in the meeting. The guide gives this dependency as the reason retry logic is essential.